An analyst at a shipping broker uses Claude on Amazon Bedrock to check multi-leg freight quotes. A few results looked off last week, and her instinct is to switch on the most powerful reasoning option and hope that fixes it.

That option is extended thinking, which gives Claude time to reason through complex problems before it responds. The decision to use it should be driven by data, in this order:

1. Decide what accuracy the task needs.
2. Run evaluations to see where the current setup stands.
3. Optimize the prompt.
4. Consider extended thinking only if accuracy on the complex task still falls short.

The order matters because extended thinking costs more, since all thinking tokens are paid for, and it increases latency. With a known accuracy target, the analyst can tell whether the feature earns its cost instead of guessing.